# Questions and answers: the numbers on a hand-built hillclimb results page

In the `claude-api` skill's eval workflow, a hillclimb tries changes to an app round by round and grades each variant on a set of cases. The report builder, `build-report.mjs`, produces `report.html`. An extra results page is written only when a guide calls for one or the user wants something `report.html` does not show.

**Can the extra page be built before the report builder has run?**
No. Run the builder first. It writes `trajectory/scores.tsv`, which is where the extra page takes its per-case scores.

**What happens on a machine with neither `node` nor `bun`?**
The builder cannot run there, so `trajectory/scores.tsv` is not written. Compute the per-case scores from `results.jsonl` instead, by the same method the builder uses.

**A score is already visible in the terminal. May it be copied onto the page?**
It may not. Every figure is calculated from the run's files, and none is typed in by hand. The files are:

- `results.jsonl`, the results
- `_state.json`, for the split and the best variant
- `errors.jsonl`, the errors
- `vN/change.*`, the change made in each variant

**What does a reader need to see before the first table?**
The top of the page names the flow, the cases x reps count, the grader and the model, listing whichever of these exist so far. It also gives the build time and one plain sentence about what the page shows.

**Is a metric name enough to explain a score?**
No. The opening text says what the score measures and whether higher or lower is better, so that a reader can tell an improvement from a regression.